Suppose someone in a sales or support channel in Slack wants to know how the code in a GitHub repository works. That person can ask Claude, while pushing changes and opening pull requests remain off limits to Claude. There is one exception: a separate grant that allows those actions lets Claude take them. This is how Claude Tag behaves when an admin has given it read-only access to the repository.